Update Service Account Workspace Member, part of the Claude API's beta organization API, rejects requests that target an archived service account. The endpoint normally replaces a service account's role in a workspace with the `workspace_role` sent in the body, but archived service accounts cannot be updated. The account in question is the one named by the `service_account_id` path parameter in `POST /v1/organizations/workspaces/{workspace_id}/service_accounts/{service_account_id}`.